**Q: Does Notion's AI assistant actually help people who have just started a job, or is it mainly for long-time users who already know the workspace?**

New hires are one of the groups it serves best, according to Notion co-founder Simon Last. Anthropic's customer story on Notion says that the Claude-powered assistant has proven especially valuable for onboarding. Last, who leads Notion's AI efforts, put a number on the usage: "When someone new joins the company, they use it 10-20 times daily." He also described what Notion hears back: "We get consistent feedback that it's amazingly useful for the first few weeks." The usage figure and the feedback are both Last's own report, and the praise he cites concerns those opening weeks specifically.